**Explaining a failed build automatically**

When a build fails, someone has to read the log, guess the cause, and decide whether the failure is flaky or real. That job needs judgment but only reads, and read-only steps are where a team begins when bringing Claude Code into CI/CD, before any write steps are added. A pipeline step guarded by `if: failure()` hands the log to Claude Code through its non-interactive `claude -p` command and collects the summary in `triage.md`:

```yaml
  if: failure()
  run: >
    claude -p "Read the build log at out/build.log. Identify the most
    likely cause, say whether the failure looks flaky or real, and write a
    three-line summary for the PR thread." >> triage.md
```